A radio station's playlist-notes generator has a helper that rewrites model names: whenever the target is Google Cloud, it swaps the hyphen before the date for an @ sign. The developer assumes that one rule covers everything hosted there.

That rule is right for only one of two offerings. Claude Models on Google Cloud comes in a Google managed form and an Anthropic managed form, and each has its own ID for Claude Haiku 4.5:

| Offering | Model ID |
| :-- | :-- |
| Google managed | `claude-haiku-4-5@20251001` |
| Anthropic managed | `claude-haiku-4-5-20251001` |

The Anthropic managed ID is identical to the one on the Claude API, so it needs no rewriting. The station's helper should check which of the two offerings it is calling and apply the @ form only for Google managed.